**A new engineer joined our Anthropic organization. How do I get her into the Production workspace?**

Add her from the Members page of the Claude Console. Organization users and developers have to be added to each workspace explicitly, and an admin does it:

1. Go to `platform.claude.com/settings/members`.
2. Click **Add to workspace**.
3. Select the workspace (Production), the organization member, and her workspace role, such as Workspace Developer.
4. Click **Add to workspace** to confirm.

These steps don't apply on Claude Platform on AWS or Claude Models on Google Cloud (Anthropic managed). There you don't assign members or workspace roles, and the cloud provider's identity and access management controls API access.